A language-learning app for corporate teams has a plan: someone checks the Claude Console a few times a day and disconnects any company whose token count passes a number the app chose.

The User profiles page in Claude Platform OAuth linked billing (beta) isn't meant for that. Its **Requests**, **Tokens** and **Your spend** figures refresh roughly once an hour, and a single request can take a few hours to show up. A company could run well past the chosen number before the page reflects it. App owners shouldn't use these figures to halt a linked customer's usage at an amount of their own choosing. Limiting usage is the job of the customer's own spend caps, so the developer should direct each company to those caps and treat the Console figures as a delayed view of usage.